An IT administrator at a game studio wants artists to search the studio's internal asset catalog from claude.ai. He has gone through the admin screens looking for a switch that lets Claude reach a private server, and he suspects that his role lacks a permission.

No such switch exists for any role. The feature he wants is MCP tunnels, which connect a private Model Context Protocol (MCP) server to claude.ai as a custom connector. Anthropic enables tunnels one organization at a time, and nobody inside the organization can activate them in claude.ai. Two conditions also apply. The studio must be on the Claude Enterprise plan, and some compliance configurations make tunnels unavailable. His next step is to confirm the plan and then ask the studio's Anthropic account team for access.